**Focus outline of the Claude button**

The focus outline on a Claude button (Claude Platform OAuth sign-in and Linked billing, in beta and subject to change) has three parts: a 2-pixel line in the text color, a 2-pixel distance from the button, and a 2-pixel ring in the fill color around the button. It is set on `:focus-visible`:

```css
.claude-button:focus-visible {
  outline: 2px solid var(--claude-button-text);
  outline-offset: 2px;
  box-shadow: 0 0 0 2px var(--claude-button-fill);
}
```